Quantity in Claude Commerce Agents counts whole units, which leaves no direct way to sell by measured weight; the backend guide in Anthropic's anthropics/commerce-agents repository says to offer such goods as fixed packs, which can be variants of a product family. Customer-chosen configurations take a different route: the selections are carried as request attributes or in a cart extension the business builds, with pricing done by the backend. That treatment, rather than variants, applies to menu items with modifiers, bundles and built-to-order products.